**Adding a tool at turn five**

A Messages API application on Claude Fable 5.2 adds an entry to `tools` partway through a conversation and sends the existing thinking blocks along. The response is a 400 error reporting an invalid `signature` in a `thinking` block that "is bound to a different conversation". Editing `system` or a past message would do the same, since thinking that already follows such a change is no longer valid. Repeating the request unchanged won't help. The mechanism responsible is the prefix check, run on each request.